# The decision object of a Claude Code PermissionRequest hook

Hooks are user-defined handlers, such as shell commands or HTTP endpoints, that Claude Code runs at fixed points in a session. The `PermissionRequest` event fires when Claude Code is about to ask the user for permission to use a tool, and a hook on this event can answer in the user's place.

The answer is a JSON object named `decision`, which the hook can return alongside the output fields that every hook has. It is the only way to grant or refuse the request, because Claude Code does not treat exit code 2 as a decision on this event. The object is nested inside `hookSpecificOutput`. This output approves a call and changes its command:

```json
{
  "hookSpecificOutput": {
    "hookEventName": "PermissionRequest",
    "decision": {
      "behavior": "allow",
      "updatedInput": {
        "command": "npm run lint"
      }
    }
  }
}
```

The `behavior` field carries the verdict: `"allow"` grants the permission and `"deny"` refuses it. An approval has a limit. If a deny rule refuses the call, the hook cannot approve it, unless a mod overrides the rule. A mod is a plugin that registers hooks as JavaScript functions that Claude Code calls in its own process.

The other fields belong to one verdict each. With `"allow"`, `updatedInput` rewrites the tool's parameters, and `updatedPermissions` holds an array of permission update entries that change permission rules, the permission mode or working directories. The hook's `permission_suggestions` input uses the same entry format, so a suggestion can be returned unchanged.

With `"deny"`, `message` gives Claude the reason for the refusal, and `interrupt` set to `true` stops Claude.